A freelance web developer lets an AI assistant write most of a client's booking site and worries that the code arrives with security holes nobody has checked. She wants the check to happen before the code reaches her.

Semgrep, a cybersecurity company and Claude customer, developed a tool aimed at this gap. It is an open-source Model Context Protocol (MCP) tool that enables AI assistants like Claude to scan the code they generate for vulnerabilities before delivering it.

The tool came out of Semgrep's vision of a future where AI both creates and secures software. Co-founder Drew Dennison expected less experienced engineers to generate more AI-written code as software development becomes more accessible, and said: "We need security tools embedded directly in the AI's generation process, plus verification systems to audit code in the chain of thought."